**`client.messages.batches.retrieve` and `processing_status`**

In the Anthropic Python SDK, `client.messages.batches.retrieve(batch.id)` fetches the current state of a job submitted to the Claude API's Batch API. The returned object has a `processing_status` field, and the value `"ended"` means the job has finished processing. Calling the method in a loop, with a pause between calls, holds the program until that point. Here `client` is an `anthropic.Anthropic()` instance and `batch` is the object returned by `client.messages.batches.create`.

```python
import time

while client.messages.batches.retrieve(batch.id).processing_status != "ended":
    time.sleep(10)
```